**Claude Tag Bundle Targets endpoints**

The Bundle Targets endpoints belong to the beta organization API on the Claude platform. A Bundle Target represents the attachment of a Claude Tag Bundle to one Slack channel or Slack workspace. All of the endpoints sit under this path:

```
/v1/organizations/claude_tag/bundles/{bundle_id}/targets
```

There are four operations. List Bundle Targets (GET) and Attach Bundle (POST) use the path as shown, while Get Bundle Target (GET) and Detach Bundle (DELETE) add `/{target_id}` to the end of it.